**How do I fit spiffe-helper into my pod so the app gets its SWA token for the Claude API without it landing on disk?**

Run it as a sidecar container. For Idira Secure Workload Access (SWA) on Kubernetes, the sidecar executes this command as the same user as your workload:

```bash
spiffe-helper -config helper.conf
```

Mount `helper.conf`, the file that sets the agent socket, audience and output directory, in the sidecar's working directory. A ConfigMap is one way to supply it.

To share the JWT-SVID (the identity token exchanged through Workload Identity Federation), define an `emptyDir` volume with `medium: Memory`. Mount it at `/run/swa-agent/anthropic` in the sidecar and in the application container. Memory backing is what keeps the token off disk.